**A colleague told me that pinning Claude's inference region falls outside HIPAA eligibility. Is she right?**

She's mistaken. Data residency on Claude Platform has the status Eligible for HIPAA readiness. Data residency is the set of controls for where your data is processed and stored, and its per-request part is the `inference_geo` parameter, which accepts `"us"` or `"global"`.

The eligibility names one applicable endpoint: `/v1/messages`, the Messages API, called with `inference_geo`. Read the status as covering that call.

You also need a model that supports the parameter. Data residency is available on select models, such as Claude Opus 5.6 and Claude Sonnet 4.6. Models older than the Claude 4.6 generation don't support `inference_geo`, and requests to them that include it return a 400 error.